**Five attempts at valid structured output**

A subagent in a Claude Code dynamic workflow may return JSON that doesn't match the `schema` given on its `agent()` call. Claude Code allows five attempts to get it right. If the fifth is still invalid, the call ends in an error, and that error carries the most recent validation failure so you can see what didn't match. To use a number of attempts other than five, set `MAX_STRUCTURED_OUTPUT_RETRIES`.